A developer writing a desktop screenwriting assistant in C# receives a reply from the Claude API's beta endpoint and expects a list of text. Each item turns out to be a general wrapper, and he needs to know what kind of block it holds before using it.

In the Anthropic C# SDK, `BetaMessage.Content` is `IReadOnlyList<BetaContentBlock>`. `BetaContentBlock` is a discriminated union, a single type that holds one of several variants, and it has 18 of them. Narrow it with the `TryPick*` methods, which test for one variant and hand it back through an `out` variable. This loop finds a block from compaction, the beta context management feature:

```csharp
foreach (BetaContentBlock block in resp.Content)
{
    if (block.TryPickCompaction(out BetaCompactionBlock? compaction))
    {
        // this block is the compaction variant
    }
}
```

Other variants include `Text`, `Thinking` and `ToolUse`.